**Experienced dev here, skeptical of unattended refactors. When does it make sense to run one in a Claude Code cloud session?**

When you can draw clear boundaries. Extracting code, splitting large files, and organizing module structure all work well in a cloud session, which runs on cloud infrastructure without your active supervision. A defined scope makes mid-task guidance unlikely, and your test suite lets Claude verify that existing functionality didn't break. For example:

```
The UserService class in /src/services/user.go is 800 lines long.
Split it into three focused services:
  - UserAuthService (login/logout/sessions)
  - UserProfileService (profile CRUD operations)
  - UserPreferencesService (settings/preferences)

Ensure all tests still pass.
```

The refactor takes time, but once the structure is specified you can start it and review the result later.